A site reliability engineer at a game studio reaches Claude through Google Cloud (Anthropic managed). During an on-call shift she must flag a player's record as suspended, using her `gcloud` login, and she doesn't know which address to call.

The operation is Update User Profile, which changes a user profile, the record of an entity such as an end-user of the studio's product. On Google Cloud (Anthropic managed), the POST goes to `claude.googleapis.com`, with the project and `locations/global/claudeOrganization/invoke` ahead of the `/v1/user_profiles/` path. The bearer token comes from `gcloud auth application-default print-access-token`:

```bash
curl https://claude.googleapis.com/v1/projects/$ANTHROPIC_GOOGLE_CLOUD_PROJECT/locations/global/claudeOrganization/invoke/v1/user_profiles/$USER_PROFILE_ID \
    -H 'Content-Type: application/json' \
    -H 'anthropic-version: 2026-10-21' \
    -H "Authorization: Bearer $(gcloud auth application-default print-access-token)" \
    -d '{"external_user_details": {"account_status": "suspended"}}'
```

`$USER_PROFILE_ID` holds the profile's `uprof_...` ID. Fields left out of the body keep their stored values.